The address mcp.makebox.ai is what the Makebox connector connects to. A seller who looks at what comes with the Claude marketplace plugin for checking Etsy SEO and writing titles and tags will find this connector there: Makebox is part of SEO Optimize Listing for Etsy.